Where can a developer get started on a support ticket routing workflow that uses Claude, and also evaluate it? The address https://platform.claude.com/dashboard leads to a place for starting on both tasks, constructing the workflow that classifies and routes tickets and assessing how it performs. That destination is the Claude Console.